Rukmini looks after the computers at a small language school. A teacher has asked to add a tool to Claude that makes printable puzzles, and Rukmini likes to note down what any new tool consists of and which outside address it talks to.

For Crossword Puzzle Maker, the Pagespool plugin in the Claude marketplace, the "What's included" part of the listing names two components. The first is "Pagespool for genxword", which connects to api.pagespool.com. The second is "crossword-puzzle-maker", described as being for use when someone wants a crossword puzzle to print. Rukmini's note therefore has two entries, with the address api.pagespool.com recorded against "Pagespool for genxword". Together they make up the plugin that lets the teacher ask Claude for a crossword and receive a sheet with the grid, clues and answers.